A continuous-improvement lead has asked the IT team three times for access to the shop-floor system and been refused each time. The project is about to stall. The custom-connector skill in Anthropic's Claude for Manufacturing plugin describes a refusal of all access by customer IT as common, and says it needs a named escalation path rather than a stalled build. The usual way through, according to the skill, is Tier 7 of its seven-tier access ladder, the scheduled export, paired with an export request. The skill says this usually unblocks the case because "IT is far more willing to schedule a report than issue credentials." The request that goes to IT is an export specification listing the exact fields, format, landing path and cadence, complete enough to act on as written.